An office manager at a small architecture practice has been clicking around the owner's paid Claude account, looking for somewhere to type the firm's tax number. She reached the billing page but skipped the payment method controls, since the card itself has not changed.

Those controls are where she needs to look. After signup, the field for entering or changing a Claude account's Tax or VAT ID (a tax identification or value-added tax number) sits inside the payment update form. That form opens with the "Update" button next to the payment method in Settings > Billing. Settings is reached by clicking the initials or name in the lower left corner of Claude.

With the form open, she should see the Tax or VAT ID field, where she enters the number and saves. The change covers future billing cycles only, and completed invoices cannot be altered retroactively.